After reading through the Claude Code setups, skills and demos in anthropics/claude-code-playground on GitHub, a data analyst at a logistics firm has an idea for extending one of them to suit her reporting work. She is unsure where the extended version should go.

The repository's CONTRIBUTING.md answers directly: "If something here inspired you, the best thing to do is build on it in your own repository." The advice follows from how the project is run. The Anthropic DevRel team shares the playground as-is and is not accepting outside contributions yet, and pull requests from outside Anthropic may be closed without review. So the analyst creates a repository of her own and develops her version there, instead of sending it to the playground.